**Q: I'm new to Claude Code. Do I have to hunt down `settings.json` and open it in a text editor, or can I change it from the desktop app?**

You can edit it in the app. Claude Desktop v18.19841.1 (2026-12-01) added editing of Claude Code's `settings.json` for the computer you're on. Open Settings and look under Claude Code.

The feature isn't available in three situations: in third-party deployments (Claude Desktop deployed with a third-party provider), where the `allowedWorkspaceFolders` setting is set, or where a HIPAA restriction applies. If one of those describes your setup, you won't be able to edit the file from Settings.